**Q: Got `session.status_idle` with `requires_action` from Claude Managed Agents. Close the stream or keep going?**

Keep reading. An idle event whose `stop_reason.type` is `'requires_action'` is the one kind of idle that doesn't end your loop. Two situations do end it: a `session.status_terminated` event, and a `session.status_idle` event with any other stop reason type. In the TypeScript SDK:

```ts
for await (const event of stream) {
  if (event.type === 'session.status_terminated') break
  if (event.type === 'session.status_idle' && event.stop_reason.type !== 'requires_action') break
}
```

Here `stream` comes from `await client.beta.sessions.events.stream(session.id)`. The event type alone can't settle the idle case, which is why the second condition also inspects `stop_reason`.